**The point between `PreToolUse` hooks and the permission prompt**

As Claude Code handles a tool call, the `PreToolUse` hooks run first. Later steps include the permission prompt, auto mode's classifier, or a `PermissionRequest` hook. A mod that wants to influence the decision after the first step and ahead of the later ones registers a hook, meaning an event handler, on the event that fires in that gap, which is `tool.check`.